**Q: Examples in anthropic-sdk-rust are meant to run against a real backend, not just illustrate an idea, right?**

Right. The CLAUDE.md contributor guide in the anthropic-sdk-rust repository defines an example as a runnable program against a real backend. It sets three further conditions. The program uses only the public API, it reads credentials and configuration from the environment, and it has no debug output or workarounds.

The guide also ties examples to helpers, its term for hand-written public code built on the generated client. A new public helper usually comes with an example, so plan on writing one if your change adds such a helper.